A systems analyst is mapping how an incoming capital call at Alter Domus becomes usable data without someone retyping it. The route runs through the company's Claude-powered document processing engine. As Anthropic's case study describes it, the engine reads incoming financial documents such as capital account statements, capital calls, distribution notices and valuations. It classifies each one and extracts the fields the business needs. What it pulls out depends on a Blueprint, which exists for each document type and defines what to extract and how to validate it. Checks run during processing, and validated data flows straight into operational systems.